**Q: A teammate says Claude in our Slack channel can't reach a service I connected for Claude Tag. Where do I look first?**

Confirm that the connector applies to that channel. Go to `claude.ai/admin-settings/claude-tag`, open the **Channels** tab under **Claude's access**, and select the channel, or its workspace if the channel isn't listed. The **Claude's access** table on that page includes access inherited from wider scopes. Its **Inheritance** column names where each bundle, and each item outside a bundle, comes from. If the connector is missing, add it to the channel, to the channel's workspace, or to a bundle that applies there. Also check that your teammate tested in a new thread, because an existing thread isn't told about a connector added after it started.